**Once a Claude model is retired it's gone for everybody, isn't it? I'm a grad student midway through a long-running study on Claude Sonnet 4.**

For this retirement there was a route for researchers. Claude Sonnet 4 (`claude-sonnet-4-20250514`) and Claude Opus 4 (`claude-opus-4-20250514`) were retired on June 15, 2026, and requests to them on the Claude API began returning an error. Researchers, however, could request ongoing access through the External Researcher Access Program.

It was something you had to request, so that program is where to start for your study. For work that didn't depend on the original models, the recommended upgrades were Claude Sonnet 4.6 in place of Claude Sonnet 4 and Claude Opus 4.8 in place of Claude Opus 4.